The QA lead at a recipe app runs a nightly Go job that leaves agent sessions behind. Throwaway test runs should be removed, while finished demo runs should be filed away. She tried assigning both outcomes to one variable, and Go reported a type mismatch.

Deleting and archiving a session are separate beta methods in the Anthropic Go SDK, each with its own return type. `client.Beta.Sessions.Delete` sends DELETE /v1/sessions/{session_id} and returns `*anthropic.BetaManagedAgentsDeletedSession`. `client.Beta.Sessions.Archive` sends POST /v1/sessions/{session_id}/archive and returns `*anthropic.BetaManagedAgentsSession`.

```go
// deleteBody is an anthropic.BetaSessionDeleteParams
deleted, err := client.Beta.Sessions.Delete(ctx, testSessionID, deleteBody)

// archiveBody is an anthropic.BetaSessionArchiveParams
archived, err := client.Beta.Sessions.Archive(ctx, demoSessionID, archiveBody)
```

Each method takes the session's ID as the string after `ctx`, followed by its own params value.